Zero data retention, the HIPAA configuration and customer-managed encryption keys each exclude an organization from a set of Anthropic pull request agents. FERPA or Access Transparency settings have a narrower effect, preventing the organization from starting Claude Approvals, the agent that applies a written approval policy. These restrictions were stated on November 23, 2026 for the agents in Claude Ship.